A hobbyist cooking app lets people paste a link to a recipe and ask for a shopping list. Its developer first wrote a small scraper that downloaded each page, stripped the markup and pasted the text into the prompt, and the scraper needed constant repairs.

Claude Platform's web fetch tool covers this job. It lets Claude retrieve the full content of specified webpages and PDF documents, which adds live web content to Claude's context. Once the tool is part of the API request, Claude determines when to fetch by looking at the prompt and at the URLs available to it. The API retrieves the page, and Claude analyzes what came back and writes its response, with citations as an option. A message such as "Summarize this article" followed by a link triggers a fetch.